**`transcripts` on a compliance review case**

`transcripts` lists the flagged messages of a case returned by the Claude API's beta List Review Cases endpoint (`GET /v1/compliance/review/cases`). The array has at least one entry and is not paginated. In each entry, `item_id` is the ID of the flagged message and `user_profile_id` is the ID of the user profile it belongs to. The profile ID is null if the message belongs to no profile or if the profile can no longer be looked up.

```json
"transcripts": [
  { "item_id": "item_id", "user_profile_id": "user_profile_id" }
]
```